Usage figures for a real estate listing tool show session time continuing well past the moment when the agent quit. The developer's cost report ends the clock at the refusal or error, so its totals come out too low.

The tool runs on Claude Managed Agents (beta, header `managed-agents-2026-04-01`) with async tools. In these sessions the agent makes its tool calls from short scripts that it writes, and the scripts can stay open after the agent stops. Session runtime accrues while the session is `running`, and open scripts can keep it in that state. After a refusal or an error stops the agent, runtime therefore accrues for as long as open scripts work. It can also accrue while the server has paused the scripts. The report shouldn't treat the stop as the end of the cost. To notice stops, the client reads `session.error` events and `stop_details` on idle events.